**My tests edit old messages, resend thinking blocks, and get no 400. So I'm fine, right?**

Not necessarily. On Claude models with preserved thinking, the prefix check verifies that `system`, `tools`, and earlier messages are unchanged since each thinking block was produced. Whether a failed check returns a 400 error depends on the model. With no behavior chosen through `prefix_mismatch_behavior`, Claude Opus 5.6 returns a 400 error (Message Batches API items are an exception), while Claude Opus 5.5 is a "possible 400 error" model: it may reject the request, or the failing blocks may reach the model and be billed. A clean test run can therefore hide a failure. Write your Claude API code defensively, to handle both the 400 error and the case with no error.